**Session states in agent view**

Agent view in Claude Code (research preview, opened with `claude agents`) begins each background session's row with an icon. Its color and animation give the state:

| State | Icon | Meaning |
| :- | :- | :- |
| Working | Animated | Claude is running tools or generating a response |
| Needs input | Yellow | Claude is waiting on something only you can provide |
| Idle | Dimmed | Nothing to do; ready for your next prompt |
| Completed | Green | The task finished successfully |
| Failed | Red | The task ended with an error |
| Stopped | Grey | The session was stopped or ended |